**Environment, key, worker**

The `self_hosted` environment, the environment key, and the worker are what a switch to a self-hosted sandbox adds in Claude Managed Agents (beta). New sessions and deployments reference the environment by its ID. You generate the key in the Claude Console, and the worker authenticates with it. You run the worker, which performs the agent's bash and file tool calls. The self-hosted sandboxes quickstart covers all three. The key isn't used by workers on Claude Platform on AWS or Claude Models on Google Cloud (Anthropic managed).